The Skills API is the part of the Claude API used to create and manage custom agent skills. It lives at the `/v1/skills` path on `https://api.anthropic.com` and is reached with two methods:

```
POST /v1/skills
GET /v1/skills
```

Unlike the Agents, Sessions and Environments APIs, which are in beta, the Skills API appears among the Claude API's non-beta APIs.